`RUNBOOK.md` is a file included with the `zoom-meeting-sdk-unreal` skill, part of the partner-built Zoom plugin in Anthropic's `knowledge-work-plugins` GitHub repository. The skill links it under the heading "Operations" and describes it as a "5-minute preflight and debugging checklist." It applies to Zoom Meeting SDK integrations in Unreal Engine, and it is listed separately from the skill's numbered "Start Here" reading order.